While building the onboarding flow for a recruiting tool, a developer reaches the point where an agency has agreed to pay for its own Claude usage. He now searches for a separate call that hands him the agency's credentials, and he isn't sure what record ties the agency to his app.

With Linked billing, part of the Claude Platform OAuth beta, he has already received both. The code exchange, which he performs when he links a customer, returns that customer's OAuth tokens and a connection ID. A connection is the record that ties the customer's Claude organization to one of his user profiles, and the connection ID identifies it. His onboarding code should capture the tokens and the connection ID from the code exchange response, because calling Claude with the agency's own access token starts from those values.